Before signing a multi-year agreement, a procurement analyst wants to know where an AI coding vendor intends to take its product, and which items are plans as opposed to shipped features.

At the time of Anthropic's case study, Zencoder's roadmap focused on expanding autonomous capabilities and enterprise features. The company was working on three items: enhanced CI/CD (continuous integration and delivery) integration for 24/7 autonomous development, remote agents with security-first deployment, and multi-agent pipelines for handling complex workflows. The team also planned to keep building on its testing strengths to push quality assurance further. These were described as work in progress. Zencoder also said through the case study that it would continually adopt improvements to the Claude Code SDK as that SDK evolves.